# Annotated fragment: two keys from `programs`

Retrieving a user profile from the Claude API returns a `programs` field that reports which Anthropic programs apply to that end customer. This trimmed fragment shows two of its keys and only the `status` of the object:

```json
{
  "programs": {
    "cyber": { "status": "pending" },
    "efs": null
  }
}
```

**The keys.** Each one names a program. `efs` is Enterprise Frontier Safeguards. Both keys are present although neither shows a program in effect, because every user profile has every key. In the C# and Go SDKs the names are capitalized: `Programs`, `Cyber` and `Efs`.

**The object under `cyber`.** An object means Anthropic has a status to report, and the status here is `pending`. Only `active` says the program applies to this user profile. `pending` and `rejected` are the other two values.

**The `null` under `efs`.** Anthropic has nothing to report for that program. It isn't a rejection. When all keys read `null`, one possible cause is that Anthropic hasn't enabled programs for your organization, which produces `null` in every key.

A plain Python check over the parsed JSON covers all of these cases:

```python
def program_applies(programs: dict, key: str) -> bool:
    entry = programs[key]
    return entry is not None and entry["status"] == "active"
```

For the fragment above, `program_applies` returns `False` for both `cyber` and `efs`.

Zero data retention (ZDR) follows the same habit of checking before granting, though it has its own conditions and status field. If an end customer has applied for ZDR, confirm that their data retention exemption is `active` before you give it to them. The application alone doesn't qualify them.